Picture a schema for product reviews in which each item has a rating and then a lengthy comment. On the Claude API, a list like this can come back with a single entry, because every item closes on long free text. Mark the comment as required (with `null` permitted if some reviews have none), then place a short required property behind it so the comment is no longer last. This is a known cause in JSON outputs, part of Claude structured outputs.